**Can I paste our whole release playbook into Slack and tell Claude Tag to remember it for the channel?**

That's a poor fit for channel memory. Claude Tag, Claude in Slack, has a limited memory budget for each channel, and a long entry crowds out everything else saved there. Keep the instructions you save short, along the lines of `remember for this channel: always post reports as a table`. A longer playbook belongs in a repository that Claude can read, so it doesn't take up the channel's memory budget.